Preparing slides for a leadership meeting, a consultant already has hours-saved data on AI coding systems and now wants results about the code itself and about money. Anthropic's Factory case study offers one of each for Factory's Droids, the autonomous, Claude-powered systems that streamline software development for enterprises. It reported a 3x reduction in code churn. It also said the Droids saved customers millions of dollars across each step of the software development lifecycle, alongside more than 500,000 engineering hours. On her slide, the consultant can cite "3x reduction in code churn" and "millions of dollars" as claims made in Anthropic's case study of Factory.